Priya runs IT for a furniture retailer and wants an inventory of where Claude has been put to work in the company's Slack. She calls List Slack Channels in the Claude Tag beta API:

```
GET /v1/organizations/claude_tag/slack_channels
```

The response covers one Slack workspace and contains its set-up channels, newest first by `created_at`. It is shorter than the channel list she sees in Slack, and that is expected. A channel that is not set up for Claude Tag is not listed, because Slack holds the full list of a workspace's channels. When she tries the warehouse team's workspace, which the organization owns only through a Slack Enterprise Grid, the request returns 404. Such a workspace returns 404 until it is set up.